**Q: If I delete a chat through the Compliance API, everything it produced disappears with it, doesn't it?**

Not everything. Deleting a chat leaves its code artifacts in place, although the chat's other artifacts are deleted along with it. Claude Docs documents are one example of a code artifact.

The scope involved on an Enterprise Admin API key is `delete:compliance_user_data`. It permits deleting chats, files, projects, project documents and code artifacts, so the same key is able to remove the code artifacts that a chat deletion leaves behind. The scope works only while the Compliance API is on, and it doesn't cover read endpoints, so add `read:compliance_user_data` if the key must also read the content.